**Q: I'm writing a parser for the response I get after updating an organization API key with the Claude API. What object comes back, and which fields should I expect?**

The beta Update API Key endpoint, `POST /v1/organizations/api_keys/{api_key_id}`, returns a `BetaAPIKey` object. Anthropic's sample 200 response has eleven top-level fields: `id`, `created_at`, `created_by`, `expires_at`, `key_type`, `name`, `partial_key_hint`, `principal`, `scope`, `status` and `type`. In that sample, `type` has the value `"api_key"`, `name` is `"Developer Key"` and `status` is `"active"`. The two time fields, `created_at` and `expires_at`, are strings such as `"2024-10-30T23:58:27.427722Z"`. Three fields, `created_by`, `principal` and `scope`, are nested objects, and the rest are strings in the sample.